A production planner oversees four assembly lines, and today the files for three of them came in while the fourth sent nothing. He still needs a report, but he would be misled by one that covered three lines and looked complete. Anthropic's Claude for Manufacturing plugin addresses this in `shared/absent-is-not-zero.md` with the instruction "Partial data is reported as partial." When one line's or one system's export is missing, the skill is told to report on what is there and to name what is not. For the planner, that means figures for the three lines along with a plain statement that the fourth line's export is missing. The guidance adds a warning against the quiet version of the mistake: "Do not let a section quietly shrink."